**Supplying your own conversion rate**

An organization that has run a fundraising campaign before may know that its top-tier conversion is closer to 2-to-1, or two prospects per closed gift. Telling Claude this in the Claude app tightens the prospect counts to match. The correction matters because Claude otherwise relies on sector rules of thumb, which a real close rate can beat or miss. For that reason, Claude's gift pyramid, its tiered chart of needed donations, should be read as a stress test and not as a launch verdict.